`--since` limits the `mcp-proxy` log commands for a Claude Enterprise MCP tunnel to the last 2 minutes, so run them within 2 minutes of a test tool call. Use the install's own cluster context, name and directory.

```bash
# Helm
kubectl -n mcp-tunnel logs -l app.kubernetes.io/component=gateway \
  -c mcp-proxy --prefix --tail=-1 --since=2m | grep "request completed"

# Docker Compose
docker compose logs --since 2m mcp-proxy | grep "request completed"
```

With several clusters or hosts, read each log and repeat the call until each shows a new line, unless your procedure names the install to test.